**We're moving nightly multi-turn jobs on Claude Opus 5.6 to the Message Batches API. Will items with mismatched thinking come back as errors, as they do now?**

They won't, if you leave `prefix_mismatch_behavior` unset. Outside of batches, Claude Opus 5.6 returns a 400 error when a request fails the prefix check, which is the comparison of `system`, `tools`, and earlier messages with what preceded each thinking block when Claude wrote it.

The Message Batches API doesn't follow those per-model results. A batch item without the setting gets no error when it fails the check, and the API can drop the thinking blocks that failed. An error-free batch therefore doesn't show that your histories passed. The setting itself is `thinking.block_binding.prefix_mismatch_behavior`, available with the beta header `thinking-binding-controls-2026-08-01`.